**Q: I've already made an edited still of my presenter holding the product. For the Seedance video in QuickDesign, what should go in as references?**

For UGC (user-generated content) product ads, the QuickDesign skill tells Claude to pass both the edited still and the raw product photos to Seedance 2.0 R2V, the reference-to-video model. The nano-banana-2 edit, which has the subject and product composited together, goes first as `@Image1`. It anchors the action, pose and setting. The raw product photos follow as `@Image2` and `@Image3`, for example a side shot and a top shot. The skill calls these pixel anchors, and their job is to keep the product from drifting or being hallucinated during 12 seconds of motion.